Arjun is organising lunch for a small design team before a client call. Choosing the food is the easy part. He worries about what comes afterwards: placing the order, paying for it, and knowing whether it will arrive before the meeting begins.

The Zomato MCP server, offered through the Claude marketplace to bring Zomato's food delivery service into Claude, covers those later steps too. Its listing says that users can place orders, follow deliveries in real time, and pay securely using QR codes, with all of it happening in a single conversation with Claude. The listing sums this up as every step of the ordering journey, "from craving to doorstep," collapsed into one AI-powered workflow.

Among the server's tools are `checkout_cart` and `get_order_tracking_info`. Arjun adds the server with the "Add to Claude" button on Zomato's marketplace page.